Waiting longer than ten minutes is possible in a `claude -p` run, Claude Code's non-interactive mode, even though background work is normally capped at 10 minutes after Claude's latest turn. One cause is a process such as a dev server or watch build that the main conversation launched: the run holds on until that process either exits or hits its own time limit, and Claude then gets an additional turn to handle the outcome. This exemption covers background commands that come from the main conversation.